Error handling written for the rest of the Claude API meets a familiar shape in the Compliance API, because both use the standard error format. A failed call has a status outside the 2xx range, and its JSON body holds an `error` object with a `type` and a `message`. One more value travels in the response headers and belongs in any escalation to support: `request-id`.